The fsi-strip-profile skill allows free-form layouts for every page of a strip profile (company profile) after the first. The options are two columns split 40/60 or 50/50, full-slide charts, or sidebar layouts. Each later page elaborates on content from the first page and keeps the typography and color scheme consistent. The suggested flow is Products/Market, then Financial Analysis, then Leadership. Anthropic publishes the skill in the investment-banking plugin of its anthropics/financial-services repository on GitHub.